**`webhook-id` and the event `id` match**

`webhook-id` is a header on each organization webhook delivery (Claude API, beta), and its value equals the `id` of the event being delivered. Anthropic might send one event to the same endpoint more than once, and every copy has that same value. Record the IDs you've processed, and skip any delivery whose `webhook-id` is already on record.